# Worked example: fast listing, confirmed deletion

A cleanup agent on the Anthropic TypeScript SDK's beta tool runner has two tools, `listFiles` and `deleteFile` (whose tool name is `delete_file`). Listing should begin at once, while deleting needs a person's approval from the app's own `askUser` function.

```ts
const runner = anthropic.beta.messages.toolRunner({
  model: 'claude-sonnet-5-6',
  max_tokens: 1000,
  messages: [{ role: 'user', content: 'Clean up the log files in /tmp/demo.' }],
  tools: [listFiles, deleteFile],
  stream: true,
  runToolsEagerly: true,
});

for await (const messageStream of runner) {
  for await (const event of messageStream) {
    if (
      event.type === 'content_block_start' &&
      event.content_block.type === 'tool_use' &&
      event.content_block.name === 'delete_file'
    ) {
      runner.deferToolCall(event.content_block);
    }
  }

  const held = runner.deferredToolCalls;
  if (held.length > 0 && !(await askUser(held))) break;
}
```

Because `stream: true` is set, the outer loop yields `BetaMessageStream` objects, and the inner loop reads their events. `await messageStream.finalMessage()` would give each full message.

Normally a reply's tools run after the loop body for that reply ends. Adding `runToolsEagerly: true` to the streaming runner makes each tool start as soon as the model finishes writing its call.

The deletion is held by `runner.deferToolCall()`. When the code sees the call at `content_block_start`, it has not started yet. `runner.deferredToolCalls` returns without waiting, which is why it is read after the stream ends. If the person declines, `break` means the held call never runs.

Deferring matters because a started tool runs to the end even if the reply is cut short or the history is replaced. The model never gets that result and may ask for the same call again.

Calls from a toolset follow an extra rule: one starts early when the toolset's earlier calls have ended and otherwise waits for the reply. The toolset's `confirm` is still asked before each call runs.